**Q: Spawn a new stdio MCP server per chat, kill it when the chat ends. OK?**

The Model Context Protocol (MCP) specification 2026-07-28 advises against it. Clients SHOULD NOT use an individual task, thread or conversation as the lifetime boundary for the stdio process, meaning the server process used with the STDIO transport. Starting and stopping that process with each chat makes the conversation exactly such a boundary.

In MCP, an open connection such as a STDIO process is not a conversation or session. A client may interleave unrelated requests on the same transport, and servers SHOULD be prepared for requests tied to multiple tasks, threads or conversations. One process can therefore carry requests from several chats.